**Setting up config for both 5.2 models on Amazon Bedrock. What values go in?**

You need one endpoint and two identifiers. Amazon Bedrock serves Claude Fable 5.2 and Claude Mythos 5.2 on the `bedrock-runtime` endpoint only. Each model is addressed there by an inference profile ID, which takes the place of the model ID used on the Claude API. Examples in Python:

```python
model = "global.anthropic.claude-fable-5-2"   # Claude Fable 5.2
model = "global.anthropic.claude-mythos-5-2"  # Claude Mythos 5.2
```

The second value is useful only if your organization is verified through one of Anthropic's verification programs, since Claude Mythos 5.2 is restricted to those organizations.